A freelance developer who uses Claude Code through the Anthropic API wants to know which model he gets from the Haiku line after updating, and what very long prompts cost him.

Claude Code 2.1.293 added Claude Haiku 5.5, whose model ID is `claude-haiku-5-5`, and made it the default Haiku model on the Anthropic API. The release lists a 1M context and two price tiers. The base price is $0.10/$0.50 per Mtok (million tokens). For prompts over 100K, the price is $0.50/$2.50, five times the base figures. Prompt length therefore matters to his bill: a prompt can fit within the 1M context and still fall into the higher tier once it passes 100K. The change of default was announced for the Anthropic API, which is the route he uses.